**Q: I just installed Anthropic's Small Business plugin. Does the hiring part do anything after a candidate accepts, or does it stop there?**

It keeps going. The plugin's hiring-screener skill, in the anthropics/knowledge-work-plugins GitHub repository, has an onboarding reference that runs from the candidate's acceptance to the end of their first 30 days. It tells Claude to generate an onboarding checklist when the business owner picks someone, and every line on that checklist carries an owner and a date. The checklist has six groups:

1. Paperwork
2. Payroll and benefits
3. Access and accounts
4. Equipment
5. People and schedule
6. Learning